`sts:IdentityTokenAudience` and `aws:CalledViaLast` appear on only one of the two STS grants in Anthropic's example custom IAM policy for Claude Platform on AWS. `sts:TagGetWebIdentityToken` is allowed on `"*"` with no condition. `sts:GetWebIdentityToken` has a statement to itself:

```json
{
  "Effect": "Allow",
  "Action": "sts:GetWebIdentityToken",
  "Resource": "*",
  "Condition": {
    "ForAnyValue:StringEquals": {
      "sts:IdentityTokenAudience": [
        "https://api.anthropic.com",
        "https://platform.claude.com"
      ]
    },
    "StringEquals": {
      "aws:CalledViaLast": "aws-external-anthropic.amazonaws.com"
    }
  }
}
```

With these conditions, the token request succeeds only if the platform's gateway makes it and names one of Anthropic's two audiences.